**I'm new to the Anthropic C# SDK. I already know the ID of the model I care about. Do I have to loop through the whole model list to find it?**

No. The Models API has a direct lookup: pass the model ID string to `client.Models.Retrieve` and await the result.

```csharp
var one = await client.Models.Retrieve("claude-opus-5-6");
```

Here `client` is an `AnthropicClient` from the `Anthropic` namespace, and the call fetches the single model `claude-opus-5-6`. Listing with `client.Models.List()` and iterating `page.Paginate()` is for the case where you want to see all available models. When you have the ID in hand, `Retrieve` is the call that fits.